Three commands in Anthropic's corporate-legal plugin produce deal and board documents. `/corporate-legal:diligence-issue-extraction` reads a VDR (virtual data room) folder and returns findings categorized by the house materiality thresholds. `/corporate-legal:material-contract-schedule` takes diligence findings and builds the disclosure schedule in the format of the purchase agreement. `/corporate-legal:written-consent` searches the user's consents repository for precedent and then drafts a board or committee written consent in house format.